**How far past its budget can a Claude Managed Agents session go when a workflow run is busy? I need a worst case.**

Allow for one extra model request per working thread. When the session reaches its budget, every open workflow run pauses, but requests already in flight aren't cut off: each thread completes the model request it had started. A run with 30 threads working at that moment can pass the budget by 30 requests.

A workflow run is the execution of an agent-written program that coordinates many agents (dynamic workflows, beta). One run has up to 64 threads working at once, a number the API doesn't guarantee, and every open run can overshoot in this way. Set the budget with that margin in mind.